**Q: Ploy plugin for Claude: which tools have general verb-style names, like start, stop and update?**

The Claude marketplace listing for Ploy, an AI marketing platform, shows 24 tools. Among them are these 13:

- `ploy_start`, `ploy_stop`
- `ploy_send`, `ploy_answer`, `ploy_questions`
- `ploy_read`, `ploy_mark_read`
- `ploy_get`, `ploy_list`
- `ploy_update`, `ploy_delete`, `ploy_recover`
- `ploy_upload`

All 13 begin with the `ploy_` prefix. The listing gives the tools by name, and it describes the overall workflow as starting a task, checking its progress, and giving Ploy feedback directly in the conversation. The other 11 tools include names such as `ploy_sites` and `ploy_visitors`.